**Q: I haven't updated VS Code on this laptop in ages. Could that be why the Claude Code icon never appears? Which version am I supposed to have?**

An old editor is one of the things to rule out. When the Claude Code VS Code extension's Claude icon isn't visible at the top right of the editor or in the Activity Bar on the left, open VS Code's **About** dialog and confirm the version is 1.94.0 or later.

The number to check here is VS Code's own version, not the extension's. If **About** already shows 1.94.0 or newer, move on to the other checks: open a file, make sure the folder isn't in Restricted Mode, and temporarily turn off other AI extensions.